# Mock interview: explaining self-hosted sandboxes at the whiteboard

**Prompt.** A Claude Managed Agents agent has to run scripts on hardware that your company operates. Which option do you pick, and what still involves Anthropic?

**Opening a strong answer.** Name the setting first: an environment whose `config.type` is `"self_hosted"`. Contrast it with `"cloud"`, under which the container is run by Anthropic. Then state what the choice buys, namely that bash, file operations and code execute in your container, with its filesystem contents and network egress staying in your environment.

**Follow-up: "So nothing goes to Anthropic?"** A good candidate disagrees and lists three kinds of data:

- *Tool inputs and outputs*, which flow to Anthropic's control plane so the model can see results.
- *The agent's skills*, which Anthropic stores and copies into the sandbox for the session.
- *Attached memory store contents*, stored and copied the same way, with changes syncing back.

**Follow-up: "Does every tool run locally?"** Two do not. `web_search` and `web_fetch` execute on Anthropic's servers even for a self-hosted environment.

**Follow-up: "How does Anthropic reach your container?"** The question has the direction reversed. Your worker process reaches out and long-polls Anthropic's work queue. Connectivity is outbound-only, and Anthropic makes no inbound connection to the network hosting the sandbox.

**Weak answers to watch for.** One claims that file text returned by a tool stays entirely local, which confuses the filesystem with a tool output. Another forgets that memory moves in two directions.